RPM, ITPM and OTPM are the three per-minute rate limits on the Claude API: requests per minute, input tokens per minute and output tokens per minute. Exceeding any one of them is enough to get HTTP 429 (Rate Limited), with the error type `rate_limit_error`. A client that stays under its RPM limit can therefore still receive a 429 if its input or output token volume is too high. This kind of 429 is retryable. A 429 caused by the usage tier's monthly spend cap is a separate case that retries do not fix.